**Reporting what a store's data can and cannot show (commerce-agents)**

A platform without its own objects for inventory alerts or order issues can still supply them to Anthropic's commerce-agents merchant agent: the backend builds them from stock and order data, limited to whichever kinds it is able to calculate. Gaps that affect the whole store, a short order history being one example, each get an entry of a source plus a single clause in the merchant context's `limitations` list. To show whether a floor price comes from the item's cost or from a store rule, the pricing context carries `min_price_basis`.